**Q: Which shell commands can the agent run in the Autonomous Coding Agent Demo (claude-quickstarts)?**

Only those on the bash allowlist, the list of permitted commands in Anthropic's demo. The README sorts them into four groups.

For file inspection, the agent can use `ls`, `cat`, `head`, `tail`, `wc` and `grep`. For Node.js work, it can use `npm` and `node`. For version control, it has `git`. For process management, the list includes `ps`, `lsof`, `sleep` and `pkill`, with the condition that `pkill` is allowed for dev processes only.

Any command outside the allowlist is blocked by the demo's security hook. The allowlist and its validation are in `security.py`.